**I mistyped the digest on my first EFS deploy and haven't passed "Test setup" yet. Separately, a teammate has an older stack called `claude-bucket`. How do we fix each?**

For yours: to correct `RoleDigest` before "Test setup" has passed, delete the stack and its unused bucket, then deploy again.

Your teammate's stack is different. The Enterprise Frontier Safeguards (EFS) CloudFormation template requires the stack name `anthropic-storage-<RoleDigest value>`, and an existing stack under another name cannot take the file. Leave it as it is and contact Anthropic.

If a deploy reports an error about `Fn::Select`, it is this same name check failing. Nothing has changed at that point, so use the right digest in both the stack name and the `RoleDigest` parameter.